**The `mime_type` field of project document metadata**

`mime_type` states the MIME type of a project document's content in the response of Get project document metadata, the Claude API compliance endpoint `GET /v1/compliance/apps/projects/documents/{document_id}/metadata`. Only one value occurs: the content is always plain text, so the field reads `text/plain`, which is also its default. In the JSON response it looks like this:

```json
"mime_type": "text/plain"
```